# A conversation about an empty trace view

Two engineers were pairing on a Claude Managed Agents (beta) deployment with a self-hosted sandbox. In that setup Anthropic runs the agent loop, while a Python `EnvironmentWorker` runs bash and file tools in the team's own container.

**Dana:** The agent clearly ran commands, but our OpenTelemetry backend shows no tool spans. Should the API be producing them?

**Ravi:** Not for tools that our sandbox runs. The API emits no tool spans for those. They come from the SDK environment worker, inside its own process, and that holds for the Python, TypeScript and Go workers.

**Dana:** What would I search for?

**Ravi:** Look for `anthropic.environment.work`. Each work item, the unit that a worker claims from the queue, gets one span with that name, and the tool spans sit under it.

**Dana:** There are none at all.

**Ravi:** Then check two conditions. The worker's process needs a registered tracer provider, and the sandbox needs a network path to the backend. Tracing requires both.

**Dana:** The provider was missing. I also have a session with a memory store that stopped right after a claim. Would its events explain why?

**Ravi:** Not if the store failed to mount. Mount failures and background-sync failures are written to the worker's logs, and the session isn't told. When a store can't be mounted at claim time, the worker fails the work item. The session then sits `idle` with stop reason `requires_action` and emits no error event.

**Dana:** So I should be reading the worker's log output for that one.

**Ravi:** Yes, starting around the time of the claim.